Priya runs operations for a furniture importer whose staff spend most of the day in Slack. Her company is on Anthropic's Team plan, and she wants to know whether there is a way for the group to work with Claude where they already talk, and whether her plan qualifies.

The answer is Claude Tag. On June 23, 2026, Anthropic announced that Claude Tag was available in beta, describing it as a new way for teams to work with Claude, starting in Slack. The beta was offered to two account types: Team and Enterprise customers. Priya's company falls under Team, so it was eligible as of that announcement. She should note that the product was labeled beta on that date and that Slack was the starting surface.